Claude refuses the final redirect from a connector if the connector's authorization server saved Claude's authorization request more than 30 minutes earlier. In that case, skip the redirect and ask the person to connect again from Claude. To detect the case, store a timestamp with the saved request. To make it less likely, keep new-account sign-up steps short and show them in the same browser session. This window is the lifetime of Claude's request when people sign up with Claude from a connector, which is a beta feature.